**Three readers who cannot look anything up: a comparison from /math-proof:siege**

Late in a run of `/math-proof:siege`, the multi-agent skill in the math-proof Claude Code plugin, the judge sub-agent writes for three readers. None of them is expected to consult the other files in the run directory, `DIR`, so each document has to carry its own content. "Engine" is the skill's word for a worker that answers a query.

| Reader | What it receives | What the judge must include | What the judge must avoid |
|---|---|---|---|
| Commit engine | One query file, then the problem statement | The route's actual content | A mere reference to the route; a copy of the problem statement |
| Verify engine | `DIR/r3_verify.md`, then the problem statement | The complete current draft proof | Retyping the draft |
| Referee | proof.md alone | Every relied-on argument, in full | Citing run files |

The first two rows come from the SELECT BRIEF. A commit query asks for a full rigorous proof along one route, and since the engine sees nothing but that file followed by the problem statement, naming a result stored elsewhere would give it nothing to work from. The ban on copying the problem statement covers any query. There is exactly one verify query, and the draft inside it is copied from `DIR/proof.md` with the shell command `cat`.

The third row comes from the FINALIZE BRIEF, which says the referee reads proof.md on its own and cannot open any other file in the directory. The files that must never be cited are `r*_q*`, `extra_q*`, `*.answer.md`, the verify report, notes and scripts. Where the proof depends on an argument that a worker produced, the judge writes it out in proof.md, rewriting it from the worker files if needed.